Claude Fable 5.2, Claude Opus 5.6 and Claude Haiku 5.5 are current Claude models, each with 1M tokens of context and 128K max synchronous output. Claude Fable 5.2 costs $8 input / $40 output per million tokens, always uses adaptive thinking (the model decides how much to think), defaults to `high` effort, and has a Jun 2026 reliable knowledge cutoff. Claude Opus 5.6 costs $4 / $20, with always-on adaptive thinking, `medium` default effort and an Oct 2026 cutoff. Claude Haiku 5.5 starts from $0.10 / $0.50, with adaptive thinking, `medium` default effort and a Jun 2026 cutoff.